Marek is sketching a new method for a Model Context Protocol (MCP) design discussion. In his draft he has written the inputs and the return data as nested, anonymous objects directly inside the method's type, and a reviewer has asked him to "follow the usual structure".

The reviewer means the principle introduced by SEP-1319, the MCP proposal created on 2025-08-08. Every data structure that an RPC method uses as its parameters (`params`) or as its result (`result`) should be a standalone schema with its own name, and the method definition should hold only a reference to it. The principle covers both directions, so Marek lifts out the inputs and the return data alike. The `tools/call` method shows the pattern, where `CallToolRequestParams` is the separately defined parameter schema:

```ts
export interface CallToolRequest extends Request {
  method: "tools/call";
  params: CallToolRequestParams;
}
```